Noticing that session IDs from the Claude Compliance API look like encoded data after the prefix, a developer considers decoding them to pull out extra details and validating them with a strict length check.

Both ideas are fragile. The `id` of a local session begins with `clls_` and is unique within the parent organization, but its format may change without notice. It should be treated as an opaque string: stored whole, compared whole, and passed back unchanged as `local_session_id` in `GET /v1/compliance/apps/sessions/local/{local_session_id}`.

The details he wants should come from the session object's named fields, such as `organization_uuid` for the child organization that owns the session and `created_at` for the first retained inference call. Since uniqueness is stated for the parent organization, `id` works as the key of a table that holds one parent organization's sessions.